# Worked example: from a slash command to a PowerPoint file

Dana uses Claude Desktop in Claude for Government and needs a deck for a team meeting. Her administrators have turned on Slides, part of the Design and Slides beta, in which Claude makes designs and slide decks on request. Her app meets the minimum version, Claude Desktop 6.6395.0.

**Brand setup.** Dana wants the deck to use her brand's colors and type. She adds a design system on her computer, which is how Claude gets those colors and type.

**The request.** In the message box on the home screen, she types the command followed by what she wants, then sends it:

```
/slides a six-slide overview of the new onboarding schedule
```

For a poster or a mockup she would type `/design` instead, provided that administrators turned Design on, since a command appears only for an enabled type. In Claude Desktop 7.37095.0 or later, she could also type either command in an open chat, an open task, or a project's page. A project's page is reached by going to **Projects** and clicking the project's card.

**Confirming.** Claude asks to create the deck, and Dana clicks **Create**. She then asks for a shorter closing slide. When Claude asks to save that change, she clicks **Update**.

**Exporting.** With the deck open, Dana clicks **Export** with her mouse, because exporting needs a pointing device. On a version earlier than 19.9903.0, she would click the deck's title first. A deck exports as HTML, PDF, or a PowerPoint file, and she picks PowerPoint. A design offers only a web page (HTML) or a PDF.